# Self-test: Claude IP allowlist limits, networks, and recovery

These exercises cover IP allowlisting, the beta feature that lets Claude Platform and Claude Enterprise organizations accept covered requests only from listed public IP ranges.

**1. Which prefix lengths are too broad: IPv4 `/7`, IPv4 `/24`, IPv6 `/28`, IPv6 `/32`?**

IPv4 `/7` and IPv6 `/28`. A CIDR range may be no broader than `/8` for IPv4 or `/32` for IPv6.

**2. A team has 1,200 individual addresses to allow. Do they fit as separate entries?**

No. The list stops at 1,000 entries. A CIDR range such as `203.0.113.0/24` covers many addresses in one entry.

**3. The organization runs self-hosted sandboxes. What do they add to the list?**

The public IPv4 and IPv6 addresses of the sandbox workers, listed together with data centers, CI systems, offices, VPNs, and proxies.

**4. Traffic leaves through a shared proxy. What risk comes with listing its address?**

An attacker with a leaked key or a stolen sign-in could potentially use it by going through that same proxy.

**5. Put the lockout recovery options in order.**

1. Connect to a listed office network or VPN and click **Try again**, reloading the page if no such button appears.
2. Ask an admin or owner on a listed network to add your address.
3. Edit the list from where you are. This requires being an admin or owner, with the checkbox that allows settings access from any IP address already selected.
4. If no admin or owner can reach the page, ask Anthropic support (support.claude.com) to turn the allowlist off.

**6. Who counts as "admin or owner" in Claude Enterprise?**

An owner or primary owner. Admins there can't change the list.